**Q: Do I need a beta header to get thinking text out of Claude Sonnet 5.6? Writing this in Ruby.**

Only for one of the two values. Thinking text is controlled by `display` in the thinking configuration, which the Ruby SDK spells `display_` (C# and Go use `Display`).

* `"updates"` requires the `thinking-display-updates-2026-08-18` beta header. It returns only a summary of each progress update, meaning the notes that the model writes between tool calls.
* `"summarized"` returns summaries of the reasoning as well as the progress updates.

Choose `"updates"` when you want progress without the reasoning, and `"summarized"` when you want both. If you set neither, Claude Sonnet 5.6 sends `thinking` blocks that hold a signature and no text.